Sending a JSON schema to the Claude API exactly as written takes one extra argument when using the TypeScript SDK's raw-schema helper. For structured outputs, which make Claude's response follow a schema, `jsonSchemaOutputFormat()` does not forward the schema untouched by default: it performs the same transformation that the Zod helper `zodOutputFormat()` performs. To skip that step, add a second argument after the schema, `{ transform: false }`.

```typescript
// inside client.messages.parse({ ... }); schema is a plain JSON schema
output_config: {
  format: jsonSchemaOutputFormat(schema, { transform: false })
}
```